**Code execution tool next to client-provided execution tools**

The code execution tool on the Claude API runs commands inside Anthropic's sandboxed container. Client-provided tools that also run code, such as a Bash tool or a custom REPL, run somewhere else: an environment the developer controls. Offering both kinds in one request puts Claude in a multicomputer environment. There, a supported model such as `claude-opus-5-6` can sometimes choose the wrong tool, or behave as though the two environments shared state when they do not.